**What lets `@Claude` run in a Slack workspace**

For people to use `@Claude` in Slack through Claude Tag, their Slack workspace has to be linked to a Claude organization. The link can cover a single workspace or an Enterprise Grid. Claude Tag calls it a workspace pairing. Anyone who has finished Claude Tag setup already has one, since setup is the point at which the first pairing gets made.